Priya is an entrepreneur looking to buy one small business and run it herself. She has a promising name on her list, and now she wants background on the firm and a way to reach whoever makes decisions there.

Two tools in the Grasp connector for Claude fit this step. `grasp_get_company` looks up a company and `grasp_search_contacts` searches for contacts, in line with Grasp's statement in the Claude marketplace that users can pull company profiles or decision-maker contacts.

Grasp includes three more tools that Priya may meet along the way. A pair of them deal with jobs: `grasp_check_job_status` checks a job's status, and `grasp_cancel_job` cancels a job. The third, `grasp_read_docs`, is for documentation. All five are available alongside the connector's tools for building, querying and exporting tables.